**Recognizing a work object by its fields**

A Claude API JSON body with `"type": "work"`, `"state": "queued"` and a nested `data` object holding an `id` and `"type": "session"` has the shape of a work item from a self-hosted environment. Alongside those, it carries `id`, `environment_id`, `metadata` and `secret`, plus `created_at`, `acknowledged_at`, `started_at`, `latest_heartbeat_at`, `stop_requested_at` and `stopped_at`. This is the `BetaSelfHostedWork` object as shown in the example 200 response of the beta Poll for Work endpoint, which developers need not invoke because the pre-built environment worker from the SDKs and CLI calls it.